**What should go on my follow-up list once a claude.ai project is deleted via the Compliance API? It's in the new projects experience.**

Check six kinds of content, because the Delete project endpoint of the Compliance API (available only to Claude Enterprise organizations) can leave each one behind:

1. Some of the project's remote sessions.
2. Sessions that predate an upgrade from a classic project.
3. Some scheduled tasks, which can keep running.
4. Artifacts that the sessions published, plus files they left on users' computers or self-hosted runners.
5. The original files that users uploaded when attaching them to messages.
6. Some chats.

A 200 response tells you the project itself is gone, but it does not cover this list. Published artifacts and local files always remain, while the other categories may or may not.